Two weeks into his first programming job, Diego has inherited a caching helper he cannot follow. His mentor is busy, and he wants a patient walkthrough pitched at a beginner.

An example slash command in the command-development skill of Anthropic's plugin-dev plugin for Claude Code covers this. It is `/explain`, saved as `.claude/commands/explain.md`:

```markdown
---
description: Explain how code works
argument-hint: [file-or-function]
---

Explain @$1 in detail
```

`$1` is the first argument, and the `@` makes it a file reference. The body goes on to tell Claude to give an overview, a step-by-step walkthrough, inputs and outputs, edge cases and usage examples, and it ends with "Explain at level appropriate for junior engineer." The example invocations name either a file or a function:

```
> /explain src/utils/cache.ts
> /explain AuthService.login
```

Diego uses the first form with the path of his caching helper.